**Cloud metadata endpoints and OpenShell proposals**

Cloud metadata endpoints such as `169.254.169.254` hand out credentials no matter what a sandbox holds on its own. For that reason NVIDIA OpenShell's policy advisor guide (v0.1.2) tells the agent never to request access to them. A policy proposal that opens `169.254.0.0/16`, `fe80::/10` or a known metadata hostname like `metadata.google.internal` is flagged by the gateway's prover, which examines each proposed change. The finding it raises for these link-local ranges and hostnames is named `link_local_reach`.